A model response may contain tool calls that an organization wants its own HTTPS verdict service, the AI security server, to see first. Anthropic can post them to that server while none has executed yet, then hold until a reply arrives or the verdict timeout passes. The request used for this is the tool call frame, whose `type` is `"tool_call"`. It belongs to Inference hooks (Claude Enterprise organizations only) and is sent only where **Validate tool calls** is turned on.